One terminal window at a vinyl record shop carries a sticky note: "do not close". It runs the Ruby script that submitted album blurbs to Claude in bulk, and the only handle on that job is a variable in memory.

The handle is the batch ID. In the Claude Ruby SDK, `client.messages.batches.create` returns a Message Batch whose `batch.id` should be stored as soon as it exists, since a batch can take up to 24 hours. The shop's script can write the ID to its database and exit. A later process loads it and passes it to whichever call it needs:

```ruby
# saved_id is the stored batch.id
client.messages.batches.retrieve(saved_id).processing_status # :ended when finished
client.messages.batches.results_streaming(saved_id)          # iterate with .each
client.messages.batches.cancel(saved_id)                     # stop the batch
```

Checking progress, reading results and cancelling all take that same ID.